**My code reads `id` from the response when it deletes a Claude API organization webhook endpoint. A reviewer flagged it. Isn't `id` the normal field to use?**

Your reviewer has a point. On the `BetaDeletedOrganizationWebhookEndpoint` object, which the beta method `DELETE /v1/organizations/webhooks/{webhook_endpoint_id}` returns, `id` is deprecated. The field to use is `webhook_endpoint_id`.

Changing over won't alter what your code receives, because `id` always has the same value as `webhook_endpoint_id`: both strings hold the ID of the deleted webhook endpoint. Rename the field you read, and any comparison or log line based on that value keeps working as before.